**We're piecing together financing for a Maryland project from several programs. How does Maryland Community Compass help narrow thousands of options, and which tools would Claude call?**

The Find Funding feature of Maryland Community Compass gives you three ways in: full-text search, filters, and profile-based recommendations. These are meant to help assemble a capital stack, meaning the combination of funding sources behind a project. On the platform's MCP server, the funding-related tools available to Claude include `search_funding`, `recommend_programs`, and `get_program_details`. The programs behind them are federal, state, and philanthropic, and they cover grants, loans, tax credits, and technical assistance. Like the server's other tools, these three are read-only.